A scientist employed by the trial's sponsor wants her name on the paper, and one of the academic investigators objects. They look at the publication policy that Anthropic's clinical-trial-protocol skill (anthropics/healthcare repository) drafts.

The skill bases authorship on four criteria of the International Committee of Medical Journal Editors (ICMJE). The first is substantial contributions to conception/design or to data acquisition/analysis/interpretation. The second is drafting the manuscript or revising it critically for intellectual content. The third is final approval of the version to be published, and the fourth is agreement to be accountable for all aspects.

Investigators and key contributors are eligible for authorship, and sponsor representatives may be co-authors if they meet the ICMJE criteria. Her employer therefore does not rule her out. If the two still disagree, the skill has authorship disputes resolved by the steering committee or the principal investigator.